A ferry-timetable app's backend makes raw HTTP calls through a small hand-written client. Its developer is adding an autonomous agent to clean up schedule files and wants to know whether these requests need anything beyond credentials.

They do. Claude Managed Agents, the pre-built agent harness on managed infrastructure, has beta status, and each request to a Managed Agents endpoint needs a beta header. Its value is `managed-agents-2026-04-01`. In raw HTTP, the header line is:

```
anthropic-beta: managed-agents-2026-04-01
```

The developer adds this line to the client for Managed Agents calls. Anyone using the SDK or the `ant` CLI has the header set automatically. If a particular Managed Agents feature comes with different header instructions, those instructions take precedence for calls to that feature.